**My MCP server publishes prompts. How do I send one to Claude without reshaping the messages by hand?**

Use the Anthropic SDK's client-side helper that converts Model Context Protocol (MCP) prompt messages to Claude API message format. In Python it is `mcp_message(message)`. With an `AsyncAnthropic` `client` and an initialized MCP session `mcp_client`:

```python
from anthropic.lib.tools.mcp import mcp_message

prompt = await mcp_client.get_prompt(name="my-prompt")
response = await client.beta.messages.create(
    model="claude-opus-5-6",
    max_tokens=1024,
    messages=[mcp_message(message) for message in prompt.messages],
)
```

Other languages name it differently: `mcpMessages(messages)` in TypeScript, `BetaMcp.Messages(messages)` in C#, `mcp.ToMessage(message)` in Go, `BetaMcp.mcpMessages(messages)` in Java, `BetaMcp::message($message)` in PHP, and `Anthropic::Mcp.message(message)` in Ruby.